A 404 `not_found_error` from the Claude API can have two causes on one family of models. The model may need data retention that a legacy zero data retention arrangement doesn't cover, or the caller may lack access to the model. Because the status fits both, access should be verified with the account team first, and retention enabled only afterward. The models that use a 404 in place of the usual 400 for the retention error are Claude Mythos models.